An empty struct literal declares most Anthropic-defined tools in the Anthropic Go SDK, but tool search needs one field filled in. On its params, `Type` is a string enum instead of a `constant.*` type, so a value is required. For BM25 tool search, set it on `ToolSearchToolBm25_20251119Param`. For regex tool search, give `ToolSearchToolRegex20251119Param` the value `anthropic.ToolSearchToolRegex20251119TypeToolSearchToolRegex20251119`.

```go
bm25 := anthropic.ToolSearchToolBm25_20251119Param{
    Type: anthropic.ToolSearchToolBm25_20251119TypeToolSearchToolBm25_20251119,
}
```